`stop_details.category` gives the category of a refusal, and code running on Claude Mythos 5.2 should read it before response content when handling `stop_reason: "refusal"`. A move from Claude Mythos 5.1 also calls for a repeated effort sweep (a comparison of effort levels), new cost and latency baselines, and a review of carried-over system prompts, skills and other instructions that were designed for earlier models.